**Q: Building an MCP client with Events support. OK to paste the event data straight into the model's context?**

It's not recommended. The MCP Events extension, defined in SEP-3415 (created 2026-10-05), says clients SHOULD sanitize or sandbox event payloads before presenting them to an LLM. A payload is the data that arrives when something happens upstream, such as a Slack message or a GitHub push, and it can carry prompt injection or malicious content. You don't need a new security model for this. SEP-3415 tells clients to follow the one that the MCP specification already defines for tool results, so event data gets the same handling as a tool's output.